`GoogleCloudBackend.fromEnv()` builds the Anthropic Java SDK backend for Claude Models on Google Cloud (Anthropic managed), which is in beta. Its inputs are `ANTHROPIC_GOOGLE_CLOUD_WORKSPACE_ID`, `ANTHROPIC_GOOGLE_CLOUD_PROJECT` and Google Application Default Credentials. The Google managed offering is served by a different class, `VertexBackend`. `GoogleCloudBackend` comes from `com.anthropic:anthropic-java-google-cloud`.

```java
AnthropicClient client = AnthropicOkHttpClient.builder()
    .backend(GoogleCloudBackend.fromEnv())
    .build();
```